**I added `add_beta()` to my Rust request but kept `client.messages().create()` and my usual `MessageParam`. Am I missing anything?**

Two of the three pieces are missing. In the Anthropic Rust SDK (itself in beta), a beta API feature calls for types from `anthropic::types::beta`, the beta's name passed to `add_beta()` on the params builder, and a request sent through `client.beta()`. Swap `MessageParam` for `BetaMessageParam` and change the call path:

```rust
let question = BetaMessageParam::user("Hello, Claude");
let params = MessageCreateParams::builder()
    .model(Model::ClaudeOpus5_6)
    .max_tokens(1024)
    .messages([question])
    .add_beta(AnthropicBeta::ContextManagement2025_06_27)
    .build();
let message = client.beta().messages().create(params).await?;
```

`AnthropicBeta::ContextManagement2025_06_27` is one example of a beta name. Pass the variant for whichever beta you want to use.